`created_at`, `updated_at` and `archived_at` are the timestamp fields in the example response of the Claude API's beta Get Federation Rule endpoint, which retrieves a federation rule (a binding of an external OIDC identity to Anthropic) by its ID. Each timestamp has a matching actor field:

```json
{
  "created_at": "2024-10-30T23:58:27.427722Z",
  "created_by_actor_id": "created_by_actor_id",
  "updated_at": "2024-10-30T23:58:27.427722Z",
  "updated_by_actor_id": "updated_by_actor_id",
  "archived_at": "2019-12-27T18:11:19.117Z",
  "archived_by_actor_id": "archived_by_actor_id"
}
```

The actor IDs in this excerpt are placeholder strings.